**Q: I wrote my first `SessionStore` adapter for the Claude Agent SDK and now I see the same transcript rows twice in my table. Did I break something?**

Probably not. After your `append()` method rejects, the Claude Agent SDK retries the batch, and a retried batch can contain entries that already reached your backend. Handling that is your adapter's job: deduplicate inside `append()` using `entry.uuid`, and skip an entry whose `uuid` you have already stored.

One caution applies. Some entries arrive without a `uuid` at all, and those must always be kept. A deduplication rule that treats every missing `uuid` as the same value would discard them, so apply the check only to entries that carry one and write the rest unconditionally.